Knowing that an older release of self-hosted Claude Managed Agents supports workload authorization grants doesn't settle whether it will start with your current grant configuration. Grants, which are in beta, give agents OAuth access tokens for protected MCP servers and are configured through `agent_identity.wag`. One option nested there deserves its own check during a rollback. If the release you are returning to doesn't have `client_id` under that setting, having `client_id` set prevents the server from starting.